**First time building a long-running Claude agent, so sorry if this is basic. I compacted the history at request 12 and computed a `remaining` value. What goes in that field for requests 13, 14 and so on?**

The same value, on every one of them. Once your code has compacted the history, include `task_budget.remaining` in each request, not only the one that compacts. Keep it fixed until your code replaces the history again, then recompute it as `total` minus the usage of all messages removed so far.

Don't lower it request by request. The server counts the content that is still in your messages, so your figure only needs to cover what was removed. Task budgets are a beta Claude API feature (header `task-budgets-2026-03-13`) on supported models such as `claude-opus-5-6`.